`a-getting-started`, also called Getting Started, is the one-time setup and readiness check in the Leadfeeder plugin for Claude. The skill confirms that the Leadfeeder account is configured, checks that ICPs (ideal customer profiles) exist, and verifies that website visitors are actually being tracked. Once those three checks are done, it runs a sample. The readiness check takes 30 seconds.